**Live output while tools are in play**

Customers of Ngozi's budgeting app stare at a spinner while the assistant works through calculations. She wants to show progress as it is produced and still let her calculator function be called automatically.

The beta tool runner in the Anthropic TypeScript SDK supports streaming. When she passes `stream: true` to `anthropic.beta.messages.toolRunner()`, iterating the runner yields `BetaMessageStream` objects instead of finished messages. That gives two nested loops: the outer loop receives each stream, and the inner loop reads that stream's events. Calling `await messageStream.finalMessage()` returns the stream's message.

```ts
const runner = anthropic.beta.messages.toolRunner({
  model: 'claude-sonnet-5-6',
  max_tokens: 1000,
  messages: [{ role: 'user', content: 'What is 15% of 2400?' }],
  tools: [calculatorTool],
  stream: true,
});

for await (const messageStream of runner) {
  for await (const event of messageStream) {
    console.log('event:', event);
  }
  console.log('message:', await messageStream.finalMessage());
}

console.log(await runner);
```

`calculatorTool` is her runnable tool, and the closing `await runner` gives the final result.